The URL https://claude.ai/admin-settings/plugins/policy opens the Policy settings page, which belongs to **Organization settings** in claude.ai. From there, a Claude Enterprise organization can have custom Skills checked automatically for security problems in claude.ai and in Claude Cowork, though Skills on the Claude API stay outside that check. The switch that controls it is labeled **Plugin security scanning**.